**No page appears in a channel with a freelancer**

Nadia's design agency uses Claude in Slack. In most channels, Claude turns a project status into a web page and posts the link. In the rebrand channel, which a freelance illustrator joined as a Slack guest, Claude doesn't publish one, and Nadia suspects a fault.

This is how Claude Tag works. The pages are artifacts, hosted on claude.ai and open to anyone with access to the Slack channel they came from. While a Slack guest is in a channel set to **Channel only**, Claude doesn't publish artifacts there.

The rule has two conditions: the channel has the **Channel only** setting, and a guest is currently in it. Nadia checks the rebrand channel and finds both are true. To get the status page, she can ask Claude in a staff channel that has no guest.